"Claude with Google Cloud's Vertex AI" is a course on Claude Academy, organized into eight topic modules. In course order they are Accessing Claude with the API, Prompt evaluation, Prompt engineering techniques, Tool use with Claude, Retrieval Augmented Generation, Features of Claude, Model Context Protocol, and Agents and workflows. The sequence opens with API access and closes with agents, passing through evaluation, prompting, tools and retrieval along the way.